The `amount` field in rows from `GET /v1/organizations/analytics/cost` is expressed in cents. This endpoint belongs to Anthropic's Usage and Cost Analytics API and reports an organization's Claude API spend. An amount of 4200 therefore stands for $42.00, and a sum of amounts has to be divided by 100 before it is reported in dollars. The unit carries into derived figures as well: an amount divided by a token count from `GET /v1/organizations/analytics/usage` is a rate in cents per token.